**A hosted server with nothing to download**

An operations engineer named Gareth runs his company's Model Context Protocol (MCP) server at a public web address, with no installable package. The listing file he generated nevertheless describes a package that doesn't exist.

That is expected. For a remote-only server, `mcp-publisher init` still generates a `packages` entry in `server.json`, the metadata file for the MCP Registry (currently in preview). Gareth replaces the `packages` array with a `remotes` array:

```json
"remotes": [
  {
    "type": "streamable-http",
    "url": "https://weather.example.com/mcp"
  }
]
```

A remote-only `server.json` must include a `remotes` entry and can omit `packages`, so he doesn't need to publish anything to npm. The remote URL must be publicly accessible. Whichever authentication method he uses, the Registry verifies that he controls the namespace in `name`, but it does not verify that he controls the remote URL.